Because current Claude models, including Claude Haiku 5.5, do not accept the `temperature` parameter, an older evaluation that varied it has to be edited before running again: remove the temperature lines and make the model the thing being compared. This applies to the Promptfoo (open-source LLM evaluation toolkit) setup in the Claude Cookbook's "Classification with Claude" guide. Its checked-in configuration and stored results in `data/results.csv` come from `claude-haiku-4-5`, tested at temperatures of 0.0, 0.2, 0.4, 0.6 and 0.8.